**Two pip commands for console spans in Python**

Printing a span on the console for a Claude request takes two things in a Python project that has never used OpenTelemetry: a current Anthropic SDK to emit the span, and the OpenTelemetry SDK with a console exporter to print it. They come from the packages `anthropic` and `opentelemetry-sdk`:

```bash
pip install --upgrade anthropic
pip install opentelemetry-sdk
```

A project that already uses the OpenTelemetry SDK skips the second line and runs just the upgrade of `anthropic`.